**`ListenerModule`: `config` and `handler`**

`ListenerModule` is the TypeScript interface that describes a listener file in the email-agent demo of Anthropic's claude-agent-sdk-demos repository. A listener is an event-driven script, and its file must have two exports. `config` is the listener configuration, typed as `ListenerConfig`. `handler` is the async function that executes when the listener is triggered; it takes the event data and a `ListenerContext`.

```typescript
export interface ListenerModule {
  config: ListenerConfig;
  handler: (data: any, context: ListenerContext) => Promise<void>;
}
```